Model retirement for the latest Claude lineup will happen no sooner than these dates on Anthropic-operated platforms:

- Claude Haiku 5.5: October 7, 2027
- Claude Fable 5.2: November 9, 2027
- Claude Opus 5.6: December 21, 2027
- Claude Sonnet 5.6: December 21, 2027

Each date is an earliest possible point, not a scheduled shutdown. The commitment does not extend to partner-operated platforms, which set dates of their own.